**Renaming a vault within the length limit**

Kenji is writing an admin form that lets his teammates rename the credential stores their Claude agents use. He wants the form to check each new name before sending anything, because a colleague once pasted a whole paragraph into a similar field and another left it blank.

These stores are vaults in the Claude API's Managed Agents beta, and a vault holds credentials for agents to use during sessions. Renaming goes through Update a Vault, `POST /v1/vaults/{vault_id}`, with the body parameter `display_name`. It is optional, accepts a string or null, and sets the new human-readable name. The name must have at least 1 character and at most 255.

Kenji's form therefore refuses an empty string and anything longer than 255 characters, then sends:

```json
{
  "display_name": "Support agents"
}
```